A two-person window-washing outfit has no service that supplies company and contact data, and the owner has no plans to get one. She fears that any prospect-building tool will refuse to start until she signs up for something.

The lead-finder skill in Anthropic's Small Business plugin tells Claude not to treat a missing connection to Apollo, a data provider, as a blocker. Its gotchas file lists this reply as the wrong one:

```
"I need Apollo connected to build a prospect list."
```

According to the skill, most owners in this segment have no data provider connected and never will. If it stalled without one, it would not work for the majority of its audience. Claude is instead told to say that Apollo isn't connected and to build the list from public sources.